"What is the smallest block that gives me a working agent with tools?" asks a freelancer who is building a report generator for an architecture practice and keeps everything in Terraform. In the Anthropic Terraform provider (beta), a Claude Managed Agents agent is an `anthropic_beta_agent` with a `name`, a `model` and a `tools` list:

```hcl
resource "anthropic_beta_agent" "reports" {
  name  = "Report Builder"
  model = { id = "claude-opus-5-6" }
  tools = [{
    agent_toolset_20260401 = {
      default_config = { permission_policy = { auto = {} } }
    }
  }]
}
```

The model is an object holding `id`, and each `tools` entry is keyed by its type. The permission policy follows the same pattern: `{ auto = {} }` is the provider's spelling of the API's `{"type": "auto"}`. His client code has a part to play too, because under `auto` a tool call can pause until the client approves or denies it.